**Q: I'm wiring up a legal research workflow. Which list-style tools does the Lawstronaut MCP server expose?**

The Lawstronaut MCP server, the Model Context Protocol server that the Lawstronaut plugin connects to Claude, has ten tools whose names begin with `list_`. The plugin's Claude marketplace listing gives them as follows:

- `list_jurisdictions`
- `list_portals`
- `list_domains`
- `list_subdomains`
- `list_categories`
- `list_subcategories`
- `list_law_types`
- `list_authority_types`
- `list_issuing_authorities`
- `list_documents`

These ten make up most of the server's fifteen listed tools. The other five are four tools with the `get_` prefix and one called `horizon_scan`.